Non-deterministic serialization means that the same data can be turned into different text on different runs. Claude API prompt caching compares the bytes of the prompt prefix, so such text misses the cache even though its meaning is unchanged. Two Python patterns cause it:

```python
json.dumps(d)        # no sort_keys=True
for item in my_set:  # iterating a set
    ...
```

Either one is a problem when its output becomes part of the prefix. `json.dumps(d, sort_keys=True)` addresses the first.